**How do I get a Python dict out of Claude's moderation reply?**

*I asked Claude for JSON and called `client.messages.create`, but what came back is an object, not a string I can parse.*

The JSON text is inside `response.content`, which holds content blocks. Find the first block whose type is `"text"`, then parse that block's `text` attribute:

```python
import json

text_block = next(block for block in response.content if block.type == "text")
assessment = json.loads(text_block.text)
```

After this, `assessment` is a dictionary you can index, for example `assessment["violation"]` if your prompt requested that field. Anthropic's Python moderation examples pair this parsing with a prompt that asks for only a JSON object, with no markdown formatting or code fences around it.